Computer use in Claude Code on macOS changed in two ways with version 2.1.339. It requires macOS 14 or later, which sets a minimum operating system version for the feature. It also refuses any app that appears on the denied apps list of the Claude desktop app, so that list applies to Claude Code's computer use as well.